A support lead at a furniture retailer wants to look at the returns-handling agent that a colleague created yesterday. She signs in to the Claude Console, searches for it, and finds nothing. The colleague insists that the creation request succeeded and that the agent is already answering test messages.

Both are right. The retailer runs a self-hosted Claude Managed Agents server, which keeps resources in its own database. Resources on such a server don't appear in the Claude Console.

The place to view them is the console on the retailer's own server. The team should point its runbooks and bookmarks there, so that anyone checking on the returns agent or another resource opens the server's console first.